Two to three hours is the time set aside for the analytical core of an earnings update, with another one to two hours for building charts. The analytical block has seven steps, numbered 5 to 11. It explains beats and misses, breaks results down by segment, geography and product, examines margins and guidance, revises the financial model, revisits valuation and the price target, and weighs any change in rating. Chart work is Step 12. These are Phases 2 and 3 of the workflow in the earnings-analysis skill, which belongs to the earnings-reviewer plugin in the anthropics/financial-services repository on GitHub.